A backend developer at a logistics firm keeps learning about security holes in her APIs late, when a review comes back after the code is already written and queued for release. She does most of her coding in Claude Code and would like the checking to happen there, while she is still building.

One option is 42Crunch API Security Testing, a plugin listed in the Claude marketplace. Its listing says it automates API security directly in Claude Code, and its stated aim is to catch API security issues during development. The listing sums up the work in four verbs, "audit, scan, remediate, validate", carried out with AI guardrails inside Claude Code.

To look into it, she can open the plugin's page at claude.com/marketplace/plugins/42crunch-api-security-testing, which offers an install option and a link to view the plugin's source.